Priya runs marketing for a small furniture shop and has an AI agent helping with her weekly reports. She wants the agent to handle her website traffic data better, and she would like an add-on that is already packaged and that comes from a known author.

GA4 Skills fits that request. It is a plugin in the Claude marketplace, made by Surendran B, and its listing is marked "Anthropic verified". The plugin provides 11 Google Analytics 4 skills for AI agents, and the GA4 in its name refers to Google Analytics 4. Because the skills are meant for agents, they match the way Priya already works. She can find the listing at https://claude.com/marketplace/plugins/ga4-skills and confirm the author's name and the verified label there.